Application security reviews at Omar's startup happen just before release, when fixes are painful. His secure-coding advice also assumes that engineers write everything by hand, although they now delegate many tasks to Claude.

Pi Security uses the Claude Compliance API to understand how engineering teams build with Claude: the tasks they delegate, the workflows they follow, and where security-relevant decisions happen. Its agentic application security guidance then reflects real development practice and catches risk earlier in the software development lifecycle (SDLC).

Omar's company is on Claude Enterprise, where the Compliance API includes session content from Claude Code via the CLI and Claude Desktop, such as prompts, responses, and tool call content. Claude Platform customers can use the API too, but without conversation content. To start, Omar asks the Primary Owner to enable the API from Organization settings > API, and an access key is created on that page.